**The order of work in one round**

Improving a Claude-powered app against a fixed eval with `/claude-api hillclimb` proceeds in rounds that follow the same sequence. First the change is applied, then it is written down, then the eval runs, and afterward the report is rebuilt so the user can open it alongside the new score. The written record of the change lives in the round's directory as `vN/change.*`. The rebuilt report, produced by the full or lite report builder, is `report.html`.